**Open Safety Cases during a bucket change**

*Two Safety Cases are still open on a workspace. Swap the bucket now, answer them later?*

Answer them first. On Enterprise Frontier Safeguards (EFS, in beta) with customer-owned storage on Google Cloud, your team responds to a Safety Case by creating a file in your bucket, at `<organization ID>/review-responses/<case_id>.json`. If the workspace's bucket has already been changed or removed, Anthropic might never read that response file.

So respond to every open Safety Case for the workspace, then wait until the cases close. Writing the response is only half of it, because the closing has to happen before you move on. After that, you can change or remove the workspace's bucket.